# Design note: whose name is on a Claude Tag action

In channels, Claude Tag acts as itself by default, and every action that it takes as itself carries the service-account identity. That identity looks different on each kind of surface.

| Surface | Identity shown | Trail |
| :- | :- | :- |
| Slack | The Claude app | Threads that anyone in the channel can read |
| Code | The Claude GitHub App, as author of commits and pull requests | A link from each commit or pull request to its originating Slack thread |
| Every other connected service | The service account that the admin created for the connector | The service's own audit log |

The last row is the general-purpose trail. The organization provisioned the credential itself, so the connected service logs Claude's actions under an account that the security team already monitors.

## The exception: personal connectors

A task in a channel may use a member's personal connectors. These run with that member's permissions, and the resulting actions are recorded under that member's name. A reviewer who filters a service's audit log by the service account alone won't see actions taken this way.

## Standing work

Routines, the standing work set up in a channel, run with the channel's credentials. The consequence for auditing is that a listing of a channel's scheduled jobs and watches serves two purposes: it says what Claude is set to do there, and it gives the permission picture for that work.